**The EasyPost plugin's tools, compared by area**

The EasyPost plugin in the Claude marketplace lets a person manage shipping from Claude through a connected EasyPost account. Its listing names 24 tools in alphabetical order. Sorted by the subject in each name, they fall into four groups of different sizes.

| Area | Count | Tools |
|---|---|---|
| Insurance, claims, and refunds | 8 | `insure_shipment`, `insurances`, `claims`, `create_claim`, `cancel_claim`, `create_claim_message`, `list_claim_messages`, `create_refund` |
| Shipments and pickups | 6 | `create_shipment`, `get_shipment`, `buy_shipment`, `create_pickup`, `buy_pickup`, `cancel_pickup` |
| Carriers, account lists, reports, and forms | 6 | `carrier_metadata`, `list_carrier_accounts`, `list_payment_methods`, `list_luma_rulesets`, `create_report`, `create_scan_form` |
| Addresses and tracking | 4 | `create_and_verify_address`, `get_address`, `create_tracker`, `get_tracker` |

The insurance, claims, and refunds group is the largest, and five of its eight tools mention claims, including a pair for claim messages. Addresses and tracking form the smallest group, with one create tool and one get tool for each subject.

The verbs in the names show further differences. Only two tools begin with `buy_`, namely `buy_shipment` and `buy_pickup`, and both belong to the shipment and pickup group. Two begin with `cancel_`: one for pickups and one for claims. Of the four `list_` tools, three cover carrier accounts, payment methods, and Luma rulesets, while `list_claim_messages` sits with the claim tools. Three names have no leading verb at all: `claims`, `insurances`, and `carrier_metadata`.